**Q: I want a full drift review across a household's entire portfolio. /alts-brief pulls in the liquid book, so it should handle that too, correct?**

Not quite. The /alts-brief skill in Anthropic's Claude for Financial Advisors plugin does set the alternative investments beside the liquid book, but the brief covers the alts sleeve specifically. When an advisor asks for the whole household picture, or the request reads that way, the skill tells Claude to state in the brief that it covers alts only.

Claude is also told to point the advisor to a different skill, /portfolio-rebalance-review. That is the one for the full multi-asset drift review and for rebalance prep.